**Does the SDK remove response fields it doesn't know about?**

*I want to read an undocumented property from a Claude API response, but it's missing from the `Message` type. I figured the client sanitizes responses and I'd have to parse the JSON myself.*

The property is still on the object if the API returned it. The Anthropic TypeScript SDK (`@anthropic-ai/sdk`) neither validates the API's response nor strips extra properties from it. To satisfy the compiler, either use `// @ts-expect-error` on the response object or cast it to the type you need:

```typescript
const client = new Anthropic();

const message = await client.messages.create({
  max_tokens: 1024,
  messages: [{ role: "user", content: "Hello, Claude" }],
  model: "claude-opus-5-6"
});

// @ts-expect-error baz is not in the types
console.log(message.baz);
```

Replace the placeholder `baz` with the property's actual name.